**Public filings, private systems and page images: inputs to a credit memo**

A credit analyst's memo draws on three kinds of material, and Claude Platform releases in May 2026 touched each of them.

Public disclosures come first. On May 18, 2026, the web search tool began returning richer SEC filing data. The purpose was grounding, meaning that a statement rests on a primary source and carries a citation to it. Financial research agents, earnings analysis and due-diligence workflows were the uses named for the change.

Internal records come second. A lender's loan history may be exposed through an MCP server that lives inside the company's network. MCP tunnels, released on May 19, 2026, were built to connect to MCP servers in a developer's private network. They were a research preview at that point, and a project plan should treat them as one.

Images come third: a chart from an investor deck, or a scanned schedule with small print. Claude Opus 4.8 (`claude-opus-4-8`), launched on May 28, 2026 and presented by Anthropic as its most capable model, accepted high-resolution images up to 2,576 pixels on the long edge, unchanged from Claude Opus 4.7. Its output limit of 128k tokens left room for a long memo with appendices.

A team that had prototyped on Claude Opus 4.7 did not lose capabilities by upgrading, because Claude Opus 4.8 launched with an identical set of tools and platform features. Support for the new model was announced specifically for the advisor tool, for task budgets and for computer use.